Line numbers in a Word document's XML shift every time an editing script runs, so numbers gathered earlier can't be relied on for the next batch of tracked changes. The docx skill in Anthropic's November 19, 2025 article on how to create Skills handles this by having Claude search again right before each new script. That grep also confirms the text and reveals how it is divided among `<w:r>` elements, the runs of text in the markup. The file being searched is `word/document.xml`.